Before Dimitri copies two freshly downloaded programs to forty Linux servers as root, he wants evidence that they arrived intact. The files are `server`, Claude Desktop's remote server unpacked from `claude-ssh.zst`, and `claude`, which is Claude Code. Both are being preinstalled for SSH remote sessions.

He first verifies Anthropic's signature on Claude Code's `manifest.json`. Then, in the download folder, with `HELPER_BUILD` and `CODE_BUILD` set to the builds he downloaded, he compares all three files with the manifests:

```bash
jq -r --arg b "$HELPER_BUILD" '.platforms[$b] | "\(.checksum)  claude-ssh.zst\n\(.binarySha256)  server"' helper-manifest.json | sha256sum -c
jq -r --arg b "$CODE_BUILD" '.platforms[$b] | "\(.checksum)  claude"' manifest.json | sha256sum -c
sha256sum server claude
```

The output should read `claude-ssh.zst: OK`, `server: OK` and `claude: OK`, followed by two checksums that Dimitri keeps for comparison on the host. The remote server's manifest, `helper-manifest.json`, isn't signed, so its checksums show only that his copies match what `downloads.claude.ai` served.